**Where an agent's default tool permission policy appears**

A retrieved Managed Agents agent shows its toolset's default settings inside an entry of the `tools` array. In the example response of the Claude API's beta Get Agent endpoint, `enabled` is `true` and the permission policy is `always_ask`, both under `default_config`:

```json
"default_config": {"enabled": true, "permission_policy": {"type": "always_ask"}}
```

Beside `default_config` sits a `configs` array. The entry that carries both keys is the toolset of type `agent_toolset_20260401`.